The Claude Agent SDK is an example of a product that can manage conversation history on a developer's behalf. That arrangement raises a question to settle when moving to Claude Opus 5.6: does the prefix check affect this setup? The check is the Claude API's confirmation that the `system` prompt, `tools` and earlier messages haven't changed when a thinking block is sent back, and by default a request that fails it returns a "bound to a different conversation" 400 error.